`SetVideoOrderTransactionBegin()` is the method on `ISetVideoOrderHelper`, the gallery video order helper in the Zoom Meeting SDK for Windows, that opens a video order transaction and clears any previously prepared order. The Zoom plugin's advanced video guide says it must be called before any users are added to the order. The guide also notes a role restriction: only the host or co-host can set the video order for all participants.

```cpp
SDKError err = orderHelper->SetVideoOrderTransactionBegin();
if (err != SDKERR_SUCCESS) return;
orderHelper->AddVideoToOrder(hostUserId, 0);
err = orderHelper->SetVideoOrderTransactionCommit();
```